**Q: I'm puzzled. Claude opened and edited files on my `Z:\` drive just fine, but when it tried to run my build script there, the command couldn't see the drive at all. This is Claude Desktop on 3P on a Windows laptop. What's going on?**

That pattern fits a network drive that was either mapped after the sandbox started or unreachable when it started. The sandbox is the VM in which Claude Desktop on third-party (3P) runs code. In either situation on Windows, the agent's file tools still work on the attached drive, while its shell commands cannot reach it. An attached folder below a DFS link always behaves this way too.

Copy the files that the build needs to a local folder, then run the script or build against that local copy.